The perpetuity growth method is Method A for terminal value in the Discounted Cash Flow guidance of the initiating-coverage skill's valuation reference, in Anthropic's financial-services repository. It is used when a company has reached stable, mature growth. In the formula, FCF is free cash flow, WACC is the weighted average cost of capital, and g is the perpetual growth rate, typically 2-3% and not exceeding GDP growth:

```
Terminal Value = FCF(final year) × (1 + g) / (WACC - g)
```